The MCP connector in Claude's Messages API covers only one part of the Model Context Protocol (MCP) specification at present: tool calls. The specification describes a wider feature set, but the beta connector does not currently support the rest. A developer planning an integration through the connector can count on Claude accessing a server's tools, and on nothing else from that set.